Microsoft Foundry (hosted on Azure) offers Resumable Messages in beta on the Messages API, so a paused Claude turn can continue in a later request with a resumption token. Seven models are listed:

- Claude Opus 5.5, Claude Opus 5, and Claude Opus 4.8
- Claude Sonnet 5.6, Claude Sonnet 5.5, and Claude Sonnet 5
- Claude Haiku 5.5

Claude Opus 5.6 is not listed, nor is any Claude Fable or Claude Mythos model. Microsoft Foundry (hosted on Anthropic) has a separate list.